**Reaching every subdomain without an asterisk**

An agent may need to search all subdomains of a site, including ones that the developer cannot enumerate. The pattern `*.example.com` looks like the answer, but Claude Managed Agents (beta header `managed-agents-2026-04-01`) refuses wildcards in the domain lists of `web_search` and `web_fetch`. Subdomain coverage is built into ordinary entries instead. Writing `example.com` takes in `docs.example.com`, any other subdomain, and the bare host too. That plain form is what belongs in `allowed_domains`, or in `blocked_domains` when the aim is to shut the whole site out.